**Q: ngrok gave me a new URL. I updated `.env` for the Linear × Claude Managed Agents quickstart, and now Linear rejects the OAuth token exchange. Why?**

You also need to update the callback URL on the Linear OAuth app. The quickstart's `src/oauth.ts` builds the redirect URI from your `BASE_URL` setting:

```
${BASE_URL}/oauth/callback
```

It sends that value on both the authorize redirect and the token exchange. Linear rejects the exchange unless the value matches the callback URL registered on the OAuth app character for character. A new ngrok URL therefore means two edits: one in `.env` and one in the Linear app.